An engineer at a staffing agency is building a transcript viewer that labels each line "employee" or "Claude". Her rule is simple: a message with role `user` and no `delivery` object (the field describing how a message arrived) gets the employee label. A tester then spots one of Claude's own answers shown as an employee's words.

Remote session transcripts from the Compliance API, which Claude Enterprise organizations can retrieve, do not support that rule. A `user` message may come from something other than a person even when `delivery` is absent. Posts that an app makes through a person's Slack account can show up as `user` messages, and so can Claude's answers from that person's own session. A safer viewer shows the role exactly as returned and avoids presenting it as proof of human authorship.